An origami-tutorial writer was prototyped on Claude Haiku 5.5 (`claude-haiku-5-5`) through the Claude API. Production may use Claude Opus 5.6 (`claude-opus-5-6`) on AWS, and the developer wonders whether the per-job spending ceiling survives the move.

It does. Managed Agents session budgets, hard dollar caps on a single session, are in beta on all Managed Agents models, including both of these. They are offered on three platforms, each in beta:

- the Claude API
- Claude Platform on AWS
- Claude Models on Google Cloud (Anthropic managed)

The required beta header is `managed-agents-2026-04-01`. Two limits are worth checking before the move. A budgeted session create is rejected with a 400 error if it references a model with no public list price. Session budgets also belong to Managed Agents only: the Messages API does not have them and offers advisory, token-denominated task budgets instead.